**From first plan to personal benchmark: the progression of AI Fluency for Scientists (beta)**

The Claude Academy course AI Fluency for Scientists (beta) assumes no prior AI experience. Its intended learners are working life scientists, whether at the bench, in computational research or in clinical work, and its parts move from preparation toward delegation and measurement.

Preparation comes first. Before an AI sees any of your work, the course has you plan how you will collaborate with it and set rules for which data you are comfortable sharing.

Context follows. According to the course, AIs tend to answer generically when they know nothing about your work. You therefore supply your research, your methods and your goals, and you make that context persist from one session to the next.

A later part, on working agentically, addresses a limit of chat: you direct each step, so the AI saves you time only while you are there. Working agentically means handing over a whole workflow and knowing whether the result can be trusted. You finish this part with a tested skill that performs some of your work the way you would, and an agent that reports on your field every week.

Measurement closes the course. New models come out often, and their public scores reveal little about your own tasks. You build a repeatable benchmark from tasks you care about and decide ahead of time what you will do when AI gets better at them. When a new model arrives, that benchmark tells you in minutes whether it is better at your work.